# Letter to a new engineer joining the catalog team

Hi Priya,

Before your first week, here is some background on one dependency that surprised me when I started. Our shopping assistant writes its answers with the Claude API, and I assumed the vectors behind our product lookup came from the same place. They can't: Anthropic has no embedding model in its lineup. An embedding, meaning a numerical representation of text that lets us compare meanings, has to come from another vendor.

You will see the name Voyage AI by MongoDB a lot. Anthropic's embeddings guide uses it throughout, and its range of models and capabilities is wide. The same guide also says to assess a variety of vendors and take the one that fits our specific use case best, so please treat the choice as open when we review it next quarter.

Two things I would like you to look into for each candidate:

First, the training data. Find out how large the dataset behind the model is and how closely it relates to what we embed, which is mostly descriptions of outdoor gear. As a general rule, a bigger or more domain-specific dataset gives better embeddings inside that domain.

Second, inference performance. That term covers how fast an embedding lookup is and what the end-to-end latency comes to. It is a particularly important consideration for large-scale production deployments, and with our traffic we count as one.

Bring your notes on both to the review, and we will compare the vendors side by side.

Best,
Daniel